Overlap each `created_at` polling window with the previous one by at least 2 business days when collecting records of Anthropic viewing or preserving your content from the Claude Platform Compliance API Activity Feed. Without that overlap, an event indexed late can belong to a window you have already read and be missed. The feed's usual indexing lag is 1 minute, but these records can surface up to 2 business days after `created_at`. The longer delay applies to the Access Transparency types `anthropic_access` and `cmek_preserve`.